**Questions and answers on the Sessions API of Claude Managed Agents on Amazon Bedrock**

*Which endpoints deal with a session's events?*
The beta API has three. `GET /anthropic/v1/sessions/{session_id}/events` lists the events, `POST /anthropic/v1/sessions/{session_id}/events` sends new ones to the session, and `GET /anthropic/v1/sessions/{session_id}/events/stream` streams them.

*What type describes a resource supplied for a session's sandbox?*
That is `BetaManagedAgentsBedrockSessionResourceParams`. A value of this type takes one of four forms:

```
BetaManagedAgentsBedrockSessionResourceParams =
  BetaManagedAgentsMemoryStoreResourceParam
  or BetaManagedAgentsS3MountResourceParams
  or BetaManagedAgentsS3ObjectResourceParams
  or BetaManagedAgentsSandboxPathResourceParams
```

The memory store form ends in the singular `Param`, and the other three end in `Params`.

*How does a client learn that an S3 resource failed?*
For a session that has an `s3_mount` or `s3_object` resource, the information comes in `session.error` events. They report a failed mount, a failed copy, or a `working_directory` that cannot be created. That list is not exhaustive, since the same event type can report other causes.

*What is a roster entry?*
`BetaManagedAgentsBedrockSessionRosterEntry` is a multiagent roster entry as resolved for a session. Where the resource type is a choice among four alternatives, the roster entry is defined as just one type:

```
BetaManagedAgentsBedrockSessionRosterEntry =
  BetaManagedAgentsBedrockSessionThreadAgent
```

Roster entries fill the `agents` array of a session's coordinator configuration, which gives the full agent definitions that the coordinator may spawn as session threads.